The `brand-review` skill in Anthropic's Marketing plugin names three situations in which it should be used. The first is checking a draft before it ships. The second is auditing copy for voice consistency and terminology. The third is screening content for unsubstantiated claims, missing disclaimers and other legal flags. The Marketing plugin is published in the GitHub repository anthropics/knowledge-work-plugins.